A laptop lid closes in the middle of a genealogy search, and the desktop app loses its connection. Hours later it reopens with no memory of which archive lookups the agent had requested.

The Claude Managed Agents session (beta) can tell it. On reconnecting to a paused session, the app finds the latest `session.status_idle` event and reads `stop_reason.event_ids`, which lists the calls to answer. A new stream delivers only events emitted after it opens, so the app opens the stream and then lists the history. In Python:

```python
with client.beta.sessions.events.stream(session.id) as stream:
    history = list(client.beta.sessions.events.list(session.id))
```

The list has a limit. With async tools, which let the agent continue while a call waits, `event_ids` can be incomplete. In such a session the app also answers the calls in the history that still wait for a reply.